Two freelancers share a client project built on Convex. Tomasz, who just joined, wants to read the whole setup guide from start to finish. Amara, who set the project up, only needs to recheck one part of it.

One tool in the Convex connector for Claude serves both of them. `get_runbook` retrieves the Convex runbook, and it can return either the complete setup guide or a specific section of it. Tomasz would want the complete guide, while Amara would want the single section that concerns her. The runbook arrives as reference material inside Claude, part of the official Convex guidance that the connector supplies for full-stack JavaScript and TypeScript applications. Retrieving it changes nothing in their project, because the connector's tools do not execute commands or modify projects.